**Default surface for an agent, with one check first**

*From a tech lead:* Writing a design doc for an agent built on Claude. I'd like a one-line recommendation for the surface, plus anything that could invalidate it.

*Answer:* The one line is this: for an agent, the default surface is Claude Managed Agents. What can invalidate it is platform availability. Managed Agents is not offered on every platform, so confirm that it is available on the one your team uses before the design depends on it. If it isn't there, the default doesn't apply to you. Your doc should also record that Managed Agents is in beta, and that working with files means uploading them or mounting a GitHub repository.